During a busy afternoon, a newsroom editor runs search after search across her team's tools, and one of them starts restricting how many requests it accepts. She still needs background for a story that is due soon.

That condition is called being rate limited, and it is one of four fallback cases in the search-strategy skill of the enterprise-search plugin, which lives in the anthropics/knowledge-work-plugins repository on GitHub. The skill gives Claude a three-part instruction: note the limitation, return results from the other sources, and suggest retrying later. For the editor, the intended reply says that one tool was rate limited, delivers what the remaining connected tools found, and proposes running the search again after some time. She gets partial material immediately and knows which part of the search deserves another try.